**Q: How do I look up inflation breakevens and credit spreads through LSEG's LFA MCP Server?**

Each has its own tool, and both start with a search. For inflation, `inflation_curve` is searched by country or currency, and it then calculates breakeven rates and real yields. The LSEG Financial Analytics Plugin files it under Interest Rate Curves (`~~ir-curves`), alongside `interest_rate_curve`.

For credit, `credit_curve` is searched by country and issuer type, with types such as Corporate, Sovereign and Agency. After the search it calculates the spread term structure. This tool has a separate category, Credit Curves, with the placeholder `~~credit-curves`.